Noor builds a plugin for her data team that hides a few tools and adds one of its own. She needed to know whether her changes reached only the main conversation or also the agents that Claude Code runs.

The relevant piece is the `tool.list` plugin hook, which a plugin uses to add tools or remove them. Claude Code 2.1.323 changed these hooks so that the tools they add or remove apply to the model and to every agent.

For Noor, on that version, a tool her `tool.list` hook removes is removed for the model and for each agent, and the tool her hook adds is added for all of them as well.